`disableCommandPluginSources` is a managed-only Boolean setting in Claude Code v2.1.229 or later. It blocks the `command` plugin source, which installs a plugin by running a marketplace-declared command on the user's machine. With `true`, Claude Code doesn't run that command, doesn't install or update command-sourced plugins, and stops loading the installed ones in terminal sessions. With `false`, command-sourced plugins are explicitly allowed. Left unset, the key follows `allowManagedHooksOnly`.

```json
{
  "disableCommandPluginSources": true
}
```